**Q: Reviewing a teammate's Agent Skill. It tells Claude to pick an API depending on the date. Flag it or let it go?**

Flag it. An Agent Skill shouldn't carry time-sensitive information, meaning content that will become outdated. A typical offender reads like this:

```markdown
If you're doing this before August 2025, use the old API.
After August 2025, use the new API.
```

Wording tied to a calendar cutoff like that will become wrong. Ask your teammate to remove the date condition and describe the present approach under a "Current method" heading. If the earlier API still deserves a mention for historical context, it can go in a separate "Old patterns" section instead of sitting in the main instructions.